**Entry level or member level? Options on computer use and browser use**

Computer use and browser use each appear in a Claude API request as one entry, called a client toolset, that declares a fixed set of member tools. That gives optional settings two possible homes. The toolset entry accepts `cache_control` and `allowed_callers`, while the setting made member by member is `defer_loading`. A single tool definition has no such split: its optional properties, which include `cache_control`, `strict`, `defer_loading` and `allowed_callers`, are all set on that one definition.